**Adding an email domain to Claude for Government without losing access**

Order matters when adding domains to a Claude for Government tenant. A tenant administrator who does not start with the domain of their own address can lose access, and one whose agency doesn't own that domain should reach their Anthropic representative before any verification. Domains Anthropic registered during onboarding need no action. Any other domain becomes active through a DNS TXT record: type the domain into **Claim a domain**, click **Claim** to see the record, publish it on the domain, and select **Verify now** after it goes live.